**Decision guide: repository skills or the Skills API in Claude Managed Agents**

Claude Managed Agents (beta `managed-agents-2026-04-01`) has two ways to give an agent a skill, meaning a `SKILL.md` file of task instructions plus any supporting files. Repository skills sit in `.claude/skills/` of a GitHub repository that the session mounts, and they work only on Anthropic-hosted `anthropic_cloud` environments. Skills API skills are uploaded and then attached to the agent definition with `skills=[{"type": "custom", "skill_id": ...}]`.

| Situation | Choice |
|---|---|
| The skill holds build and test conventions | Repository skill |
| The skill is a review checklist or deploy runbook | Repository skill |
| A pull request should change the skill together with the code | Repository skill |
| The skill is an organization-wide asset that spans repositories | Skills API |
| The skill needs versions independent of any codebase | Skills API |
| The skill must be available in sessions that mount no repository | Skills API |

The case for the repository is that the instructions travel with the code. Anyone who clones it, whether a person or an agent, receives the same ones.

Each skill can be decided separately, because the two mechanisms coexist on one session and the agent's list of skills shows both kinds.

Matching names need no renaming either. When the repository has a `verify` skill and the organization has attached its own `verify` through the Skills API, both appear, each at a different path, and the agent's model (`claude-sonnet-5-5`, for example) picks one based on the request. Two mounted repositories that ship a skill with the same name are handled alike: both are announced, each under its own mount path.